**Comparison: three families of extraction failure**

The `failure-modes.md` file of Anthropic's clinical-note-extract skill (repository anthropics/healthcare) sorts most of its eight failure modes by what goes wrong and which kind of guard works.

| | Silent failures | Confident answers | Mislabeling |
|---|---|---|---|
| Members | Batched-document recall collapse, silent output truncation, unit/value confusion on numerics | Required-field fabrication, fabricated terminology codes, parametric-knowledge leakage | Assertion flattening |
| The file's diagnosis | The output gives no signal of a problem | The model prefers a confident answer over an honest null | Labeling fails while detection usually succeeds |
| Guard | Structural (one note, explicit completeness count, range flag), not a post-hoc check | `null` as default, with proof (span, validated code) for any positive value | A fixed assertion taxonomy in `assertion-classes.md` |

In the silent family, truncation (failure mode 6) means that a request to "list all X" yields a subset presented as complete. The file notes that omission, not hallucination, is the dominant error on long inputs, and the orchestrator's completion report (`SKILL.md` step 4) guards against it. Unit/value confusion (failure mode 7) covers swaps between raw and percent-predicted values, swaps between pre- and post-bronchodilator values, and implausible numbers such as FEV1 = 470%. Rule 7 range-checks numerics.

Among confident answers, fabricated terminology codes (failure mode 3) are well-formed SNOMED, CUI, MeSH, MedDRA or ICD identifiers that either do not exist or point to the wrong concept. Rule 4 (never emit a code) and the orchestrator's validation pass work together against them.

Mislabeling differs from both. The model usually finds a negated or hypothetical mention, according to the file, but reports it under the wrong polarity.